Wanting every kind of agent activity to appear progressively in a spreadsheet-cleanup assistant, a developer passes a long list of event types when opening a Claude Managed Agents stream. The request fails with a 400 that names `event_deltas`.

That parameter opts a connection into live previews, the early events sent while the model is still generating. A 400 naming it means that a value is invalid or that there are too many. Only `agent.message` and `agent.thinking` are accepted, and a request may carry at most 100 values. Trimming the list fixes it, as in the Python SDK:

```python
stream = client.beta.sessions.events.stream(
    session_id=session.id,
    event_deltas=["agent.message", "agent.thinking"],
)
```

With `agent.message`, the stream sends an `event_start` followed by text deltas. With `agent.thinking`, it sends only the `event_start`, as a signal that thinking has begun.